A freelance science journalist, Maren, liked the finished report she generated on renewable energy. She also wants the raw notes gathered along the way, so that she can read what the searches turned up before anything was charted.

Maren ran the Multi-Agent Research System, the Python `research-agent` demo in the `anthropics/claude-agent-sdk-demos` repository, and the notes are saved to disk. In this demo, Researcher subagents are the helper agents that gather information from the web. Each Researcher has two tools: `WebSearch` for searching and `Write` for saving files. Every Researcher stores its findings as Markdown files in `files/research_notes/`.

The Lead Agent splits a request into 2-4 subtopics and spawns the Researchers in parallel, so that folder collects findings from all of them. Maren opens `files/research_notes/` and reads the Markdown files directly.